**I don't use time buckets, so the analytics API honors my timestamps to the exact minute, right?**

It doesn't. The Usage and Cost Analytics API (beta) rounds both `starting_at` and `ending_at` down. With `time_bucket_width` set, they drop to a UTC bucket boundary, and with no bucket width they drop to the hour. An unbucketed query ending at 09:20 UTC therefore ends at 09:00.

Hourly buckets work the same way. With `time_bucket_width=1h`, a `starting_at` of `2026-09-01T10:43:00Z` becomes `2026-09-01T10:00:00Z` and an `ending_at` of `2026-09-01T15:43:00Z` becomes `2026-09-01T15:00:00Z`. The response covers 10:00 to 15:00 UTC, which adds 43 minutes at the front and loses 43 at the back. Send timestamps already on a boundary to get exactly the range you asked for.